Someone pasted a database password into a deployment-troubleshooting bot built on the Claude API. The developer deleted it from the saved transcript and plans to let the API skip any reasoning that no longer matches.

The setting he has in mind belongs to preserved thinking, which checks that the history before a replayed `thinking` block is unchanged. `prefix_mismatch_behavior: "drop_block"` keeps requests succeeding, but it leaves that thinking in the stored history. After removing a secret, personal data or injected text, he has to strip the thinking by hand.

He removes the block the 400 names and every later `thinking` and `redacted_thinking` block, and leaves them out. If the history holds `role: "system"` messages or two same-role messages in a row, he strips every such block. Manual stripping also applies where the setting cannot be sent or where thinking is off.